**Q: Quick check before I run it: /code-review in Claude Code just reports problems and leaves my files alone?**

A: That's right. `/code-review` is a built-in Claude Code skill that reviews your current diff and reports its findings without editing files.

A skill is a folder of instructions, scripts and resources whose full body loads when it is invoked, and typing the slash command is one way to invoke it. Anthropic uses `/code-review` as its example of a skill in its June 2026 article on steering Claude Code. The skill defines the playbook, so the same structured approach is followed every time you invoke it.